**Saving Zoom webhook bodies under a timestamp and event name**

Capturing Zoom webhooks for later replay means storing each request body in its own file. The partner-built Zoom plugin for Claude, in Anthropic's knowledge-work-plugins repository, shows how in its testing guide. Files go in a `webhooks/` folder, and each name joins `Date.now()` to `req.body.event` with an underscore and ends in `.json`.

```javascript
const filename = `webhooks/${Date.now()}_${req.body.event}.json`;
fs.writeFileSync(filename, JSON.stringify(req.body, null, 2));
```

These two Node.js lines run at the top of the handler, and normal event processing follows them. The handler is the POST route registered with `app.post('/webhook', ...)`.